The 15-Minute Rule is Step 6 of the Debugging Guide in the archived repository anthropics/riv2025-long-horizon-coding-agent-demo. It applies when the coding agent has been stuck for 15 minutes and has three parts. The first is a Think tool checkpoint that reconsiders assumptions, unchecked areas, simplification and a different approach. The second is a git checkpoint:

```bash
git add .
git commit -m "WIP: Debugging [issue]"
```

The third is to consider a different implementation, a simpler solution or a temporary workaround.